The parallel tool use health check on the Claude API is a single ratio, the average number of tool calls per tool-calling message. Its numerator is the total count of `tool_use` blocks, each of which is one tool call from Claude. Its denominator is the number of responses containing at least one such block, so text-only responses are left out. When parallel calls are working, the ratio should be greater than 1.0.